Getting from nothing to a shell prompt that is ready for the Kubernetes install of self-hosted Claude Managed Agents takes three things. First come the local tools: the `ant` CLI, `openssl`, `docker buildx`, `kubectl`, and `helm`. Second is access: if a Claude Console organization you belong to already has it, sign in and switch to that organization, and otherwise ask your Anthropic account team. Third is the download, which you extract and whose top directory you stay in for all install commands. That download is the release archive.